A hotel-booking assistant logs details of every failed Claude call, reading them from the exception's response object and from hooks on its HTTP client. The developer upgrading to the `anthropic` Python SDK 1.x wonders whether all that logging needs a rewrite.

In 1.x the HTTP layer is `httpx2`, the maintained fork of `httpx`, so the objects coming out of the SDK are `httpx2` types. That covers `APIStatusError.response`, `APIConnectionError.request`, and the `.http_response`, `.headers` and `.url` attributes on raw and streaming responses. The `request` and `response` arguments passed to `http_client` event hooks belong to the same group.

Their attributes are identical to those of the old `httpx` classes, so code that reads values off them keeps working untouched. The edits are limited to `isinstance` checks and annotations that name the old classes, for example `httpx.Response` becoming `httpx2.Response`.